An operations lead at a security vendor patches flaws when someone notices them, and her request logs don't show who made each call. Her company's constrained product (a Constrained Offering) is approved through the Cyber Verification Program (CVP) at the Specialized Access tier.

The Anthropic Cyber Defender Program Requirements, version 1.0, effective November 16, 2026, require vulnerability management as well as misuse logging and monitoring for that offering. She needs a documented vulnerability management program consistent with industry standards. Each invocation of the Program Model (the model named in the company's approval) must be logged so that it is attributable to the Approved End Customer and individual user, kept at least 90 days, and the offering continuously monitored for misuse. Every request must carry a unique identifier for the end customer. Without those identifiers, Anthropic may need to suspend model access for the entire offering to address suspected misuse.